Six cross-linked files are required to put a comment into a Word .docx document, which is a ZIP archive of XML files. That figure comes from the docx skill in Anthropic's anthropics/skills repository on GitHub. Because several linked parts are involved, the skill's instruction to Claude is to use a helper that produces them. The helper is the Python script `scripts/comment.py`, with its path given relative to the skill's own directory.